**When your prompt and your design system disagree**

Suppose your CLAUDE.md lists Inter as the body typeface, and you ask Claude Code for a page set in a different font. The prompt wins. If you say nothing about fonts, the design system's Inter outranks whatever Claude would have chosen itself. That is the order of precedence for the visual design of a Claude Code artifact, a live claude.ai page available on Pro, Max, Ultra, Team, and Enterprise plans: prompt first, project design system second, Claude's own choices third.